**At what moment in an agent run can I safely change the `thinking` parameter?**

After Claude has delivered its full response and before the next turn starts. In the Claude API, an entire tool loop is one assistant turn, and a turn runs with a single thinking setting. If `thinking` changes between a tool call and the request that returns its result, no error tells you about it. The API serves that request with thinking off, and it can strip thinking blocks that would otherwise leave the turn invalid. The change also causes cached messages to miss. Hold the value steady until the loop is done, then apply the new one. If you suspect a change slipped in mid-turn, look for `thinking` blocks in the response to see whether Claude thought.